Summing environment-wide session counts across several orchestrator instances overcounts them in Claude Code self-hosted environments (public beta, Team and Enterprise plans), because each instance publishes the same figure. `MAX` gives the true number and `SUM` does not. This holds for sessions assigned to an alive runner, exposed as `claude_code_self_hosted_orchestrator_pool_active_sessions`, and for sessions still waiting on a runner, exposed as `claude_code_self_hosted_orchestrator_pool_pending_sessions`. The orchestrator is the optional autoscaling process, and a runner is the process that executes cloud sessions on your hosts.

```
max(claude_code_self_hosted_orchestrator_pool_pending_sessions)
```